Claude can generate regulatory documentation as a follow-up to a study comparison built from Benchling data. After the user has reviewed the comparison, they continue the same conversation and ask for a polished report. An example of such a prompt is: "From these results, generate a Study Report that I can include in my regulatory submission."